**Q: How do I stop Claude from filling gaps with its own estimates when it analyzes filings I've uploaded?**

Add a boundary to the prompt that tells Claude to stay inside your documents and what to do when they fall short. This wording works for a financial analysis:

```
Work only from the documents I've uploaded; where the filings don't support a number, say so instead of estimating.
```

The first clause limits Claude to the uploaded set, such as a company's 10-K, 10-Q, proxy, trial protocol and patent filings. The second asks it to report an unsupported number openly and not to estimate around the gap. Put the boundary in the same prompt that states your decision, names the documents and lists the deliverables, such as a research memo and a downloadable model.